**Several computer actions in one turn, with no beta header**

Developers who want Claude to issue multiple computer use actions in a single turn can get that through batch actions on the Claude API. The version that offers them also turns `zoom` on by default, takes per-member settings in `configs`, and works without a beta header. An integration built on `computer_20251124` can stay there, since the earlier betas are still available, but moving means reworking the request shape and how tools are handled. The version to move to is `computer_toolset_20260801`, out of beta since August 19, 2026.